One response is not always the whole of a polled time window, and a client has two ways to cope. It can pick a smaller range, such as 15 minutes in place of an hour. It can also page inside the window, copying the response's `last_id` into `after_id` on each following request. On Claude Platform's Compliance API Activity Feed, the field that flags a possible further page is `has_more`: `true` means the window might contain more than one page, and `false` ends the paging.